**Claude Code and codebase indexing**

Claude Code, Anthropic's coding tool, does not index your entire codebase. It also does not use a vector database (a store of numeric representations of content, used for similarity lookups) to hold information about your code. What it has is a system prompt and a series of tools, and it uses those tools to search the code and read files on command when it needs to understand something.